**Q: Can Claude add a few new lines in the middle of a file without having to replace something? There's nothing to swap out, I just want extra text there.**

Yes, that's the job of the `insert` command in Claude's text editor tool (`str_replace_based_edit_tool`). Besides `command`, the call carries three parameters: `path` for the file being modified, `insert_line` for the position, and `insert_text` for the new content.

Read `insert_line` as "after this line." A value of 15 means line 15 stays where it is and the new text follows it. To place text ahead of everything else in the file, the value is 0.

```json
{
  "command": "insert",
  "path": "primes.py",
  "insert_line": 15,
  "insert_text": "# Prime list helpers\n"
}
```

The tool runs client-side, so your application performs the insertion and returns the result.